**We just started using Claude on Amazon Bedrock. Is there any guidance on how much history of our requests we should keep?**

Anthropic's recommendation is to log your Claude activity on Bedrock on a rolling basis of at least 30 days. The 30 days is a lower bound, so a longer window also fits the advice. Two purposes are behind it: understanding your own activity, and being able to investigate potential misuse. Bedrock's invocation logging service is the tool for this, since it can log the prompts and completions from your usage. Turning it on doesn't give AWS or Anthropic access to that content.